**Q: If I cancel Claude Ultra, do the API credits sitting in my Console organization vanish immediately?**

They don't. Credits you've already received remain usable until their expiry date, which you can see in the **Promotional credits** section of the Claude Console Billing page. What ends is the supply: no new API credits are issued once the plan ends. This applies equally to Claude Max, Ultra, and Team plans, and to three kinds of change: canceling, getting a refund, or downgrading to an ineligible plan such as Free or Pro. Included credits expire at the end of each billing cycle (or monthly for annual plans) without rolling over.